**Running the auto mode classifier on Claude Sonnet 4.6**

By default, Claude Code sends auto mode's action reviews to Claude Sonnet 5. To have Claude Sonnet 4.6 do that reviewing, you need Claude Code v2.1.302 or later and the full model ID `claude-sonnet-4-6`. Put the ID in `~/.claude/settings.json`, inside `env`, as the value of `CLAUDE_CODE_AUTO_MODE_MODEL`:

```json
{ "env": { "CLAUDE_CODE_AUTO_MODE_MODEL": "claude-sonnet-4-6" } }
```